**Claude Opus 5.6 and Claude Sonnet 5.6: summaries are not guaranteed**

Claude Opus 5.6 and Claude Sonnet 5.6 can send back a thinking block with no text even when the Claude API request sets `display` to `"summarized"` in `thinking`. That can happen in a response that ends normally, so a blank block does not prove that something failed. To learn whether the reasoning was interrupted, look at the response's stop reason. It shows whether a refusal or the output limit cut the reasoning off.